Reading an earnings preview, a financial journalist sees growth percentages for two divisions and the words "y/y not available" for a third. She asks why the report didn't fill the gap.

That wording is deliberate in the `earnings-preview-single` skill, part of the S&P Global plugin in Anthropic's anthropics/financial-services repository. Year-over-year (y/y) comparisons need the same quarter one year earlier. Calculating y/y for Q3 2025 requires Q3 2024, which is the 5th quarter back, so four quarters of data would fall short. The skill therefore has Claude pull 8 quarters of segment data rather than 4, calling `get_segments_from_identifiers` with `num_periods=8`.

If the prior-year quarter's segment data is not in the API response, the skill tells Claude not to estimate or fabricate it. Claude is to state "y/y not available" in the report instead.